**Three signals from an agent at work**

Take a Claude agent that queries a database several times. Reasoning over every result before the next action is interleaved thinking. Brief notes delivered as text between the calls, with the reasoning itself kept out of view, are progress updates. Short lines that stream during thinking and state what Claude is currently working on are thinking titles. Each is a thinking feature of Claude Platform.